Sofia runs a tutoring app built on Claude and keeps her own running tally of tokens for each profile her requests name. The Claude API already reports that breakdown through Get Token Usage By Dimension (`GET /v1/organizations/analytics/usage`). With `user_profile_id` in `group_by[]`, each row's `group.user_profile_id` gives the user profile the usage was attributed to, as a tagged `uprof_` ID such as `uprof_01M33NeYUQK2WV9PpYcsPHLi`. The field is populated only with that grouping, and it is null for usage that named no profile.

```bash
curl -G https://api.anthropic.com/v1/organizations/analytics/usage \
    -H 'anthropic-version: 2026-10-21' \
    -H 'anthropic-beta: analytics-usage-cost-2026-08-24' \
    -H "Authorization: Bearer $ANTHROPIC_API_KEY" \
    -d 'starting_at=2026-09-01T00:00:00Z' \
    -d 'group_by[]=user_profile_id'
```

The request needs an Admin API key or an API key with the `read:analytics` scope. This is a beta endpoint, and it returns a 400 error to organizations with HIPAA readiness enabled.